Creating a Zoom app and getting its credentials into your own code takes five steps. A developer opens marketplace.zoom.us, then clicks **Develop** followed by **Build App**. After choosing an app type, the developer sets up OAuth and scopes, and finally copies the credentials into the application. That sequence is the Quick Start of the `zoom-general` skill, which belongs to the partner-built Zoom plugin kept in the GitHub repository anthropics/knowledge-work-plugins.